**Q: Got a concrete example of what Claude's lit review map looks like?**

Claude Academy gives one. A grad student had read twenty papers on AI in K-12, lost the thread, and asked Claude to map who agreed with whom and where the real disagreements were. Claude drew five argument clusters inline in the conversation:

- AI literacy
- AI-powered pedagogy
- Student agency
- Assessment & analytics
- Critical & equity

Tension lines, which mark where camps disagree, joined the clusters. The expanded panel for AI-powered pedagogy listed its core claim, key voices, what they agree on, and blind spots. The student could then check those blind-spot panels against their own sense of the literature.